Oluwaseun is writing a Windows client for a design agency's review meetings. His log needs to tell apart three moments: the local user presenting, a colleague presenting, and the app watching a colleague's screen.

According to the Windows Meeting SDK guide in the Zoom plugin (anthropics/knowledge-work-plugins), the `SharingStatus` enum carries these distinctions. It reaches the app through the `onSharingStatus(status, userId)` callback of a share event listener. `Sharing_Self_Send_Begin` and `Sharing_Self_Send_End` mean you started or stopped sharing. `Sharing_Other_Share_Begin` and `Sharing_Other_Share_End` mean someone else started or stopped. `Sharing_View_Other_Sharing` means you are viewing someone's share. The guide's listener starts capture on the "other" begin value:

```cpp
case Sharing_Other_Share_Begin:
    std::cout << "User " << userId << " started sharing" << std::endl;
    if (m_onStarted) m_onStarted(userId);
    break;
```